**Q: What exact settings do I need to hunt down history edits before pointing production at `claude-fable-5-2`?**

This test is for code that builds its own `messages` array. Claude Fable 5.2 runs a prefix check, which verifies that the `system` prompt, `tools` and messages ahead of a `thinking` block haven't changed. To see where your code fails it:

1. Run a session against `claude-fable-5-2`.
2. Send the `thinking-binding-controls-2026-08-01` beta header.
3. Set `prefix_mismatch_behavior: "drop_block"`, so affected blocks are dropped and the session continues.
4. Log `input_transformations`.
5. Fix every `prefix_binding_mismatch` entry in that log.

You can skip this if Claude Code, claude.ai, Claude Managed Agents or the Claude Agent SDK manages the conversation history for you.